An answer about a set of contracts can be checked when each fact comes with a quote that matches the document. In Anthropic's Claude for Healthcare plugin, which is experimental, such quotes are substring-verified at insert time, and the chat answer is assembled from the findings that passed. The plan shown before the run appears in the same chat. Evidence that isn't contiguous, like table cells, gets a `judged` citation, which the model attests to and which is not matched as a substring. The skill that works this way is Contract Reasoning (`skills/contracts`).